# Organizing Deposition Topics Around a Case Theory

In the deposition-prep skill of Anthropic's claude-for-legal litigation-legal plugin, a topic is something counsel wants to establish or explore with a witness. Step 3 of the skill's workflow sorts topics into five kinds, all organized around the case theory: background, good facts, bad facts, impeachment and the pivot fact. Claude is told to take the theory, the pivot fact, the key facts for and against, and the eDiscovery platform from `~/.claude/plugins/config/claude-for-legal/litigation-legal/CLAUDE.md`.

Background always opens the outline. It covers the witness's role, tenure, responsibilities, reporting structure and interactions with the key players. The stated purpose is to lock in uncontroversial facts before the witness is defensive.

Good facts are secured before any confrontation. They come from the config's list of key favorable facts, limited to those this witness can establish, and from documents supporting the theory that the witness authored or received. Bad facts are handled by confronting the witness with documents. The skill reasons that the witness will be asked about these facts anyway, so counsel should get its version first and should know how the witness will explain the documents that hurt.

Impeachment material is conditional, meant for a witness who is hostile or who contradicts. It has two components: prior inconsistent statements, drawn from documents, prior testimony or declarations, and documents that contradict what the witness is expected to say.

The pivot fact is the fact on which the case turns, and the questions that establish or undermine it receive the most careful construction. Their form depends on the witness's posture, with tight closed leading questions for an adverse witness, controlled open questions for a friendly one and a mixed form for a neutral one.